**A nearly blank screenshot is not a cheap one**

Testers of a mobile game attach screenshots to a QA triage bot, often captured on very high-resolution monitors. The developer assumed that a mostly empty loading screen would cost Claude little to read, yet it bills like a busy battle scene of the same dimensions.

Claude's vision inputs, both images and PDFs, are tokenized by pixel area, at roughly one token per 28×28 patch. Cost therefore follows resolution and ignores how much information the picture holds.

Downscale before sending to the Claude API, to whatever size the task needs. A safe default is 1280×720, which caps an image near 1,200 tokens: 921,600 pixels divided by 784 per patch is about 1,175. That figure reflects the current formula, so verify it in Anthropic's Vision documentation before building a cost estimate on it.